**Connecting to a STDIO MCP server by hand from Java code**

Testing the Spring AI weather server from Java, without Claude for Desktop, takes four steps: describe the process to launch, wrap that description in a STDIO transport, build a synchronous client, and initialize it. The server is a Model Context Protocol (MCP) example on protocol version 2025-11-25.

```java
var stdioParams = ServerParameters.builder("java")
  .args("-Dspring.ai.mcp.server.stdio=true", "-jar", "/ABSOLUTE/PATH/TO/PARENT/FOLDER/mcp-weather-stdio-server-0.0.1-SNAPSHOT.jar")
  .build();
var stdioTransport = new StdioClientTransport(stdioParams, McpJsonDefaults.getMapper());
var mcpClient = McpClient.sync(stdioTransport).build();
mcpClient.initialize();
```

The first step is handled by `ServerParameters`, the second by `StdioClientTransport`, and the last two by `McpClient`.